Priya is a backend developer at a data processor that serves hospitals. Her team builds on Anthropic's API, and she heard that a customer's admin set up healthcare compliance in their Claude workplace account. She wants to know if API customers get the same option, and whether everything her team calls would be included.

The self-serve HIPAA configuration flow exists in both Claude Enterprise and the Claude Platform (API), so an eligible admin of her organization can use it. In that flow, the admin reviews and accepts the Business Associate Agreement (BAA), downloads the implementation guide, and enables the configuration, which can't be turned off.

Her second question needs more care, because not every feature is covered. Anthropic directs customers to check the lists in the Help Center and the API docs. Priya can compare the features that her team uses against those lists.